Where should inference or an agent loop run, and should a given capability live in existing Model Context Protocol (MCP) primitives, in Tasks, or in a possible Agents Extension? No answer to either question is decided in advance by the charter of the group that studies agent-backed systems over MCP. They are weighed in the discussions of that group, the MCP Agents Interest Group.